The developer of a weekly board-report generator has split the company's metric definitions into separate files by department. Often the report needs just one metric, and he wants Claude to have a fast way of locating it within those files.

His setup is a domain-organized Agent Skill: a folder with a main `SKILL.md` and one reference file per domain. `SKILL.md` can include a "Quick search" section that lists grep commands for finding specific metrics:

````markdown
## Quick search

Find specific metrics using grep:

```bash
grep -i "revenue" reference/finance.md
grep -i "pipeline" reference/sales.md
grep -i "api usage" reference/product.md
```
````

Each command pairs a search term with the reference file where that topic lives, and `-i` ignores letter case. The section sits alongside the links to the full files, so Claude has both a way to open a domain's file and a way to search it.